Long agent runs on the Claude Messages API can exceed the 32 MB limit on a request body if the client resends the full message history on every turn. After server-side compaction, a beta feature (`compact-2026-01-12`) that replaces history with a summary, the older messages add only overhead because the server dropped them when it compacted. The dividing line is the latest content block of type `compaction`.